A Java service that receives Claude Managed Agents webhooks needs the signature and timestamp of a request checked and its event parsed. The Anthropic Java SDK does these steps in a single beta call, which either yields the event or throws `AnthropicWebhookException`. That call is `unwrap` on `client.beta().webhooks()`, fed with the request's unmodified body and its headers.

```java
var params = UnwrapWebhookParams.builder()
    .body(rawBody)
    .headers(Headers.builder().putAll(requestHeaders).build())
    .build();
var webhookEvent = client.beta().webhooks().unwrap(params);
```